`reloadSkills` is a boolean output field for Claude Code SessionStart hooks. Setting it to `true` makes Claude Code re-scan the skill and command directories after the SessionStart hooks complete, so skills that a hook installs are available in the same session. Skill discovery normally runs before those hooks finish. Without the field, files a hook writes into `~/.claude/skills/` or `.claude/skills/` can therefore be missing when the first prompt runs.

```json
{"hookSpecificOutput": {"hookEventName": "SessionStart", "reloadSkills": true}}
```